`skill_id` identifies a custom skill when it is attached to an agent in Claude Managed Agents. Prebuilt skills cover four kinds of output: `xlsx` for spreadsheets, `docx` for documents, `pptx` for slide decks and `pdf` for PDFs, and they fit jobs that produce those artifacts. A session accepts up to 500 skills, a total that counts prebuilt and custom skills together.